**What a complete rule has to say**

Each rule in a Claude Approvals policy file states a reason, a scope, and an effect. The reason is a single line of text under `purpose`. The scope, meaning which changed files in a pull request the rule matches, is a list of patterns under `paths`. The effect comes from one or more of three keys: `verdict` for what Claude does and who has to approve, `advisory` for classifiers to run, or `findings` for who may close a classifier's finding. Any one of the three is sufficient.

```yaml
# in .claude/approvals.yml, under rules
  - purpose: "Infrastructure changes take two people."
    paths: ["infra/**"]
    verdict: { claude: comments, seats: 2 }
```